**What do I actually get if I add the Brevo plugin from Automations.app to Claude?**

Brevo Skills – Automations.app is a plugin listed in the Claude marketplace, and it bundles 12 skills for working with Brevo. Its listing names nine areas that those skills cover: contact consent, segments, email campaigns, automation, double opt-in, transactional email, testing, reporting and deliverability. Individual skills each handle one kind of job. For example, brevo-campaign-drafts drafts an email campaign or newsletter, brevo-ab-testing designs campaign A/B tests, and brevo-contacts-and-consent prepares a contact import or migration. The marketplace page offers an "Add to Claude" link for adding it.